**Self-test: auditing an eval for a Claude API application**

An eval scores a system on test cases against reference ("gold") answers, often with a model acting as judge. Answer each question before reading on.

**1. Two models are being compared, and the gold answers were derived from one of them. How severe is this?**
It is top severity. Gold derived from a model under comparison is likely to make the results actively misleading, which is worse than making them noisy.

**2. An agent under test can open the file that holds the expected answers. Which level does this belong to?**
The same top level. The defect is called reachable ground truth.

**3. The judge gives one output different grades on different runs. Is this a lesser issue, since it resembles noise?**
No. A non-deterministic judge is listed with the most serious defects and is reported ahead of issues that only add noise or limit generality.

**4. The audit comes back clean. Is there anything left to suggest?**
Two practices apply regardless of the outcome. One is maintaining the eval as a living suite that changes along with the system it measures. The other is a periodic review by a strong model.

**5. What does the reviewing model read, and what is it asked?**
It reads the cases, the rubric (the grading criteria) and a few graded transcripts. It is asked where a reasonable person would disagree with the label.

**6. What is the larger counterpart of that review?**
The tier-3 auditor in the eval health checklist, which audits case sets in three tiers, is the scaled-up version of it.